**Decision guide: choosing an input token limit for Claude API requests**

An input token limit is a number your app sets for itself. The app counts each request with `client.messages.count_tokens()` and sends it only when the count is under the limit. Two figures, both listed for each model on the models overview page, decide what the limit should be: the context window and the price for each million input tokens.

**Will the request fit?** The context window is the most tokens a model can take in one request, and Claude's answer counts toward it. A limit equal to the context window is therefore too high. Keep the limit below the window and leave room for the answer. Claude Opus 5.5 (`claude-opus-5-5`) has a context window of 1 million tokens, so a limit for that model has to sit under 1 million with space to spare for the reply.

**What may one request cost?** Input is priced per million tokens, so a token limit is also a ceiling on the input cost of a single request. A limit of 200,000 tokens is a fifth of a million. With that limit, the input of one request to Claude Opus 5.5 costs no more than about a fifth of the model's price per million input tokens.

**Which figure sets the limit?** Use whichever is stricter for your app. If your only concern is failed requests, work down from the context window. If you want to cap what one request costs, start from the price. On Claude Opus 5.5, a 200,000-token limit is far inside the window, so it mainly acts as a cost cap.